**My impression is that at investment firms Claude Code is only for developers. Is that right?**

Not according to Anthropic's guide "The AI investment firm." Developers and quants do work in Claude Code, but the guide says analysts, operators, and support staff are starting to work in it too. For developers and quants, the guide describes running Claude Code under the firm's controls, and it names three: per-user attribution, sandboxing, and a shared library of approved skills. The guide presents the use by analysts, operators, and support staff as something that is beginning, not as established practice across the firm.